`networkPolicy.egress.anthropic` takes the forward proxy's IP ranges and port on a new Helm install of a Claude Enterprise MCP tunnel that uses the chart's egress policy:

```yaml
networkPolicy:
  egress:
    enabled: true
    anthropic: {port: 3128, cidrs: [10.20.0.15/32]}
```

A running stack is handled differently. Leave `anthropic` unchanged until a second egress policy change, because a new value can cut the old pods' connections. Add the forward proxy under `mcpServers` with its `cidr` and `port`.